**Self-test: who can see and change EFS data?**

Mark each statement true or false. All five concern Enterprise Frontier Safeguards (EFS, in beta) with a bucket in the customer's own cloud account, on Amazon S3 or Google Cloud Storage.

1. An administrator of the customer's bucket can read the model reasoning in Sealed Safety Data.
2. Anthropic's identities can read the Transcripts in the bucket.
3. Anthropic can read a Safety Case Response that the customer's team stored in the bucket.
4. Anthropic's identities can edit that response.
5. Once Safety Cases are delivered to the bucket, Anthropic holds no record of them.

**Answers**

1. False. Sealed Safety Data (prompts, responses, and model reasoning) is encrypted in Anthropic's format for automated safety monitoring. The customer's team can't read it, even in storage it owns. For readable prompts and responses the team uses the Transcript.
2. False. Transcripts are written for the customer's team, and Anthropic's identities can't read them in the bucket.
3. True. Anthropic can read Safety Cases and Safety Case Responses there. With Amazon S3, the reads happen through the review role. Safety Correspondence, which covers Safety Cases, Safety Notices, and Safety Case Responses, is the category that both the team and Anthropic can read.
4. False. Those identities can neither write nor change Safety Case Responses.
5. False. Whatever the delivery destination, Anthropic also keeps a record of Safety Correspondence that authorized Anthropic personnel can read. No prompts or responses are in that record.